`userId` identifies the host in Zoom's meeting creation call, `POST /v2/users/{userId}/meetings`. According to "Meeting + Webhooks + OAuth Refresh Orchestration", a guide in the partner-built Zoom plugin for Claude (anthropics/knowledge-work-plugins), an app that creates meetings with Server-to-Server OAuth should pass an explicit host `userId` or email instead of relying on `me`. The guide's `createMeeting(tokenBroker, userId, payload)` function takes the value as an argument and encodes it into the URL, with `token` coming from `tokenBroker.getToken()`:

```ts
return fetch(`https://api.zoom.us/v2/users/${encodeURIComponent(userId)}/meetings`, {
  method: 'POST',
  headers: {
    Authorization: `Bearer ${token}`,
    'Content-Type': 'application/json',
  },
  body: JSON.stringify(payload),
});
```